A Claude for Government member who stays inactive for 12 hours (720 minutes) is signed out under the default configuration, whichever product they use. Administrators can change that period to anything between 15 and 40,320 minutes, the upper end being 28 days. Below the tenant level the period can only get shorter: organizations and groups may reduce the tenant's figure, or the default if the tenant never chose one, but not extend it. The control, under **Sessions and access** on the **Config** page, is **Session idle timeout**.